**Five steps to camera and preview in a Zoom WinForms app**

Getting the camera and preview running in a Zoom Video SDK WinForms app is the fifth of five C# steps, performed by `StartVideo()`. Before it comes `JoinSession(...)`, and before that `Initialize()`. Event subscriptions, such as `SessionJoined`, `PreviewVideoReceived` and `RemoteVideoReceived`, are set up ahead of initialization. According to the flow in the Zoom plugin's UI Integration Guide, everything begins by constructing the object that creates the C++/CLI `ZoomSDKManager`, which is done with `new ZoomSDKInterop()`.